**Q: If Anthropic hosts the agent, don't I have to hand it my MongoDB connection string?**

No, not in the design that the Claude Cookbook's MongoDB Atlas fraud-review agent uses. The work is split in two. The Claude Managed Agents loop runs on Anthropic's side, while the data path runs in your own Python notebook process, which talks to MongoDB Atlas through `pymongo`. As a result, `MONGO_URI` (the connection string) and the embedding key never enter the agent or its sandbox. The agent requests data through custom tools and receives only the JSON results that your process sends back. MongoDB Atlas serves the retrieval signals and stores the decisions and audit trail.